**`BetaManagedAgentsWebSearchToolConfig`**

`BetaManagedAgentsWebSearchToolConfig` is the configuration object for the `web_search` tool in a Managed Agents agent, returned by the Claude API's beta Create Agent endpoint (`POST /v1/agents`, beta header `managed-agents-2026-04-01`). Its `type` and `name` are both `"web_search"`. Besides the boolean `enabled` and the `permission_policy`, it has three optional fields. `allowed_domains` and `blocked_domains` are each an array of strings, and `user_location` is a `BetaManagedAgentsUserLocation` or null.